"Publish to org" submits a skill to your organization's library on Claude Team and Enterprise plans. Open the skill and click the button. If your organization requires review, choose how you'd like it offered (Available to install, Installed by default, or Required), add release notes for the reviewer if you wish, and submit. Your choice is a proposal. The reviewer, an owner or someone with permission to review requests, can change it and also decides whether everyone or specific groups get the skill.